One tool is all that the Embat plugin for Claude lists in the Claude marketplace. Although the plugin is described as handling questions across several finance areas, among them cash, debt, treasury forecasts and payments, its tool list does not have a separate entry for each area. The single entry is named `ask_tellme`.